`api-auth-method-mapping` is a skill in the API Connections - Automations.app plugin, which Automations.app lists in the Claude marketplace. Its job is to design least-privilege authentication for an API connector. The methods in its scope include API keys, bearer tokens, OAuth and vendor-specific methods, and it does this design work without sharing real secrets.